**Brave user here. Where does Claude Code's native messaging host config live if I'm not on Chrome or Edge?**

Chromium-based browsers other than Chrome and Edge read the same file, `com.anthropic.claude_code_browser_extension.json`, from their own configuration directory, which is named after the browser. This is the configuration Claude Code installs the first time you enable Chrome integration with the Claude in Chrome extension. Brave on macOS, for example, uses:

```text
~/Library/Application Support/BraveSoftware/Brave-Browser/NativeMessagingHosts/
```

On Windows, every browser has a registry key of its own. Brave's is:

```text
HKCU\Software\BraveSoftware\Brave-Browser\NativeMessagingHosts\
```

Check that location if the extension still won't connect after you select "Reconnect extension" in `/chrome` and restart both Claude Code and the browser.